A translation agency's Ruby script needs to walk through every file that it has uploaded to Claude in order to build an inventory. The developer has begun sketching a hand-written loop that fetches one batch of results after another.

The Anthropic Ruby SDK already handles that iteration. In the Claude Files API, which stores uploaded files under IDs, `client.files.list` supports `auto_paging_each`, a method that goes through the listed files across pages:

```ruby
client.files.list.auto_paging_each do |file|
  puts file.id
end
```

The block handles one file at a time, so the custom paging loop can be dropped. The Files API is out of beta, which means this call carries no beta header. Using `client.files` this way needs SDK version 1.64.0 or later.